"Deprioritize" is the label for a recommendation that costs high effort and returns low impact, while "Do first" goes to the opposite case of low effort and high impact. The remaining two combinations are "Plan for next sprint", for high effort with high impact, and "Do if time allows", for low effort with low impact. These four cells form the 2x2 impact-effort matrix used by the performance-report skill in Anthropic's Marketing plugin to order its recommendations.